**Lifetime of the `org:admin` token**

The `org:admin` access token, which authenticates Admin API requests for customer-owned storage in Enterprise Frontier Safeguards (beta), is a short-lived credential. A value placed in `ANTHROPIC_AUTH_TOKEN` therefore doesn't keep working indefinitely. The signal to watch for is a 401 error: when a request returns one, obtain a new token. This holds whether the request was sent with cURL, the `ant` CLI or one of the Anthropic SDKs.